A trademark triage memo named `clearance-<mark-slug>-YYYY-MM-DD.md` lands in a folder chosen by whether a matter is in progress. Without an active matter in enabled matter workspaces, the file is written here and the path is shown to the user:

```
~/.claude/plugins/config/claude-for-legal/ip-legal/outputs/clearance-<mark-slug>-YYYY-MM-DD.md
```

With matter workspaces enabled and a matter active, it is written inside the matter's own folder:

```
~/.claude/plugins/config/claude-for-legal/ip-legal/matters/<matter-slug>/outputs/clearance-<mark-slug>-YYYY-MM-DD.md
```

An active matter's `history.md` also gains a one-line entry. These are the output rules of `/ip-legal:clearance`, a skill in the ip-legal plugin of Anthropic's claude-for-legal repository.